**Two extension-driven tabs with different era rules in the MCP Inspector**

Watching a server's events arrive in the MCP Inspector web client depends on two things at once: the server declares the Events extension, and the connection uses the modern protocol era, not the legacy one. Only then is the Events tab offered, with subscriptions to the server's event types. Fetching or looking through a server's skills has no era restriction. A declaration of the Skills extension, SEP-2640, is enough on a legacy or a modern connection to bring up the Skills tab.